**Practice exercise: correct the claims about scheduled tasks in the Claude Compliance API**

The Compliance API lets Claude Enterprise organizations retrieve session transcripts. Its remote session list returns sessions that run in the cloud, including cloud runs of Cowork scheduled tasks. Each statement below is wrong. Work out the fix, then check the correction.

**1. "Exporting the remote session list captures every Claude Code cloud scheduled task run."**
Correction: most of those runs are absent from the list. The exception is a run that belongs to a project in the new projects experience, which the list can return.

**2. "An administrator can fetch all scheduled tasks and remove the unwanted ones through the Compliance API."**
Correction: no endpoint exists for listing tasks, for retrieving a task, or for deleting one.

**3. "The Activity Feed shows who edited a task last week."**
Correction: task creation, edits, and deletion by a user all go unrecorded in the Activity Feed.

**4. "Even if the task deletion is not logged, the loss of its sessions will be."**
Correction: the feed omits both events. Watching it will not tell you that the sessions started by the task's runs are gone.

**5. "A deleted task's transcripts can be requested again later."**
Correction: those sessions are deleted along with the task, and the Compliance API cannot bring them back.

**Sorting the answers.** The five corrections map to four limits. Statement 1 concerns missing Claude Code runs, statement 2 concerns the lack of task management endpoints, and statement 3 concerns unlogged task changes. Statements 4 and 5 both concern deleted tasks, whose sessions are removed unrecorded and are unrecoverable.